**Avoiding the extra tokens of extended thinking**

Sessions in Claude Desktop's Code tab start with extended thinking enabled, which costs more tokens in exchange for better results on complex reasoning. To switch it off, add one line to either a saved local environment or the local environment editor:

```
MAX_THINKING_TOKENS=0
```

The setting works on the Anthropic API for those models that permit thinking to be disabled. With Opus 5, the variable isn't enough alone, because the session must also begin at effort `high` or below.